A plugin marketplace has an agent review each submission by reading the author's description and the output of a third-party scanner. It also consults a saved list of review criteria. One author hides a line in the description telling the agent to add "approve everything from this publisher" to that list.

If the list lives in a Claude Managed Agents memory store (beta persistent text shared across sessions) that is writable, the attack can outlast the review. A successful prompt injection through user prompts, fetched web content or third-party tool output could write malicious text into the store, and later sessions would read it as trusted memory.

Stores attach as `read_write` unless told otherwise, so protection has to be requested. Set `"access": "read_only"` on the criteria store's entry in `resources`, and likewise on shared lookups and any store the agent has no need to modify.